An engineering manager reviewing an estimate for a Zoom meeting-insights tool questions a line item. The developer has budgeted for two connections to Zoom, and the manager wants to know what the second one buys.

Zoom RTMS uses a signaling WebSocket for control and a media WebSocket for data. The Zoom plugin's RTMS connection architecture reference, in the partner-built folder of anthropics/knowledge-work-plugins, gives four reasons.

The first is separation of concerns: control logic doesn't interfere with media streaming. The second is independent scaling, since signaling and media servers scale differently. Third is fault isolation: reconnecting the media connection doesn't require re-authentication. The fourth is split mode support, which lets each media type have its own connection. For the manager's tool, the third point means a dropped media socket can be reopened without re-authenticating.